# Decision guide: who should see each identity provider?

With split domains, a verified domain in a Claude parent organization signs in through several identity providers (SSO applications). The feature is in beta under centralized management, on Enterprise plans and Claude Platform. Each identity provider's page has two settings under **Single sign-on**: **Who can sign in with this identity provider?** and **Show this identity provider on the sign-in page?**

| Goal | Choice |
|---|---|
| Anyone at the domain may use it | "Everyone at its domains" (the default) |
| Limit it to synced users | "Only people in its SCIM directory" |
| Test it before rollout | "Hidden at sign-in" |

**Choosing the directory restriction.** Directory sync must be set up for that identity provider. Sign-in is then limited to people the directory lists as active, plus parent organization owners and the primary owner of each organization under the parent, which prevents owners from locking themselves out. Parent organization admins get no such exception. One side effect is that anyone can type an email address on the sign-in page and tell whether it belongs to that directory.

**Choosing to hide it.** "Hidden at sign-in" acts immediately and removes the identity provider from every sign-in page. It doesn't block use: people can still start from its tile in the identity provider's app dashboard, if one is shown, and Claude then has them confirm their email address. That suits a trial, in which an admin adds the hidden identity provider to the domain, tests from the tile, then shows it and removes the old one.

**Choosing a name.** Whenever users at a domain can pick between two or more identity providers, the names are visible to anyone who knows the domain, including people with no account.